A platform engineer named Tomas has several MCP servers connected to Claude Code. Some came with a plugin, some he added himself, and some belong to the project. When Claude calls one of their tools, he wants his script to note where that server was defined, and he has been keeping a hand-written lookup table to do it.

The table is unnecessary on Claude Code v2.1.274 or later. When a `PreToolUse` hook, which runs just before a tool call is processed, fires for an MCP tool, its JSON input includes an `mcp_server` object. The object holds the server's `name` and a `source` saying where the server's definition came from. Values of `source` include `plugin`, `sdk`, and configuration scopes such as `user` and `project`.

```bash
#!/bin/bash
jq -r '"\(.tool_name) \(.mcp_server.name) \(.mcp_server.source)"' >> mcp-calls.log
```